`BetaWebhookEventData` is the type of the `data` field on a `BetaWebhookEvent`, the payload object of the Claude API's beta webhooks. It is a union, meaning that `data` holds one of many object shapes, and each member has its own `type` string, such as `session.created` or `vault.archived`. The members cover sessions, vaults, vault credentials, agents, deployments, deployment runs, environments, memory stores, user profiles, external keys and External Storage. The envelope's top-level `type` is always `event`, so the kind of event is read from `data.type`.